**Q: Building a form where customers paste their issuer URL for Claude Managed Agents. What validation should it have, and can the form be anonymous?**

It shouldn't be anonymous. The customer issuer is the Anthropic URL that identifies the organization running the agents, and it is what you later match against `iss` in each workload authorization grant (beta, available by request). Collect it only through a channel where you can confirm the customer's identity.

For validation, check that the URL starts with `https://identity.anthropic.com/issuers/` and refuse anything else. A well-formed value looks like `https://identity.anthropic.com/issuers/iss_abcdefghijklmnopqrstuv`. Both conditions apply: the right prefix and a confirmed sender. Then store the full URL with that customer's account.